An operations analyst has been asked to find numbers showing what AI might save an audit team, and he needs figures he can attribute. Anthropic's case study on the accounting firm Armanino gives three. It lists estimated time savings in audits from using Claude: a 65% reduction in time spent on manual writing tasks and a 60% decrease in follow-up clarifications needed. It also reports 2 weeks from idea to production for new AI-powered tools. He should label the percentages as estimates, since that is how the case study presents them, and credit them to Anthropic's account of Armanino's use of Claude on Amazon Bedrock. The figures describe one firm's experience.